**Q: In `find_one_by` on the `anthropic_beta_bedrock_memory` Terraform data source, I was going to write `path_prefix = "/notes"` to catch both `/notes/` and `/notes-archive/`. That works like an ordinary string prefix, doesn't it?**

It does not. In the Anthropic Terraform provider, `path_prefix` must end with `/` and matches whole segments. `/notes/` matches `/notes/todo.md` but not `/notes-archive/todo.md`.

The field returns only memories whose path starts with the prefix, and omitting it lists the whole memory store. The value appears in request URLs, so do not include secrets or personally identifiable information in it.

```hcl
data "anthropic_beta_bedrock_memory" "example" {
  memory_store_id = "memstore_..."

  find_one_by = {
    path_prefix = "/notes/"
  }
}
```